**Wildcard matching in Bash permission rules (Claude Code 2.1.0)**

Wildcard pattern matching for Bash tool permissions was added in Claude Code 2.1.0, a release of Anthropic's agentic coding tool. The `*` character can be placed at any position in a rule. The changelog gives three examples, with the wildcard at the end, at the start and in the middle:

```
Bash(npm *)
Bash(* install)
Bash(git * main)
```